**`user_canceled` in a Claude Office add-in error paste**

Seeing `user_canceled` in the raw error of a Claude Office add-in error paste does not necessarily mean that the user dismissed anything: the broker assigns that value to any popup close it cannot classify. Together with a sign-in popup that loops or shuts at once, it signals that the tenant has not granted admin consent to the Claude app. A Global Admin resolves this by approving a consent URL, which is produced by the `:consent` command of Anthropic's claude-for-msft-365-install plugin.